# Review comments on a helper that converts Claude model IDs

This Python function is meant to turn a Claude API model ID into the ID for another platform:

```python
def platform_id(api_id, platform):
    if platform == "bedrock":
        return f"anthropic.{api_id}-v1"
    if platform == "google-cloud":
        return api_id
    return api_id
```

**The Bedrock branch adds `-v1` to everything.** For the Claude 4.6 generation and later, the Amazon Bedrock format is `anthropic.claude-{name}-{major}[-{minor}]`, as in `anthropic.claude-sonnet-4-6`, `anthropic.claude-opus-4-8` and `anthropic.claude-opus-5`. Claude Opus 4.6 is the exception. Its ID, `anthropic.claude-opus-4-6-v1`, was the final one to include the suffix, which Anthropic dropped starting with Claude Sonnet 4.6. A corrected branch for this generation and later:

```python
def bedrock_base_id(api_id):  # 4.6 generation and later only
    suffix = "-v1" if api_id == "claude-opus-4-6" else ""
    return f"anthropic.{api_id}{suffix}"
```

The result is a base model ID. The `bedrock-runtime` endpoint additionally needs an inference profile prefix such as `global.` or `us.`.

**The Google Cloud branch is right for newer models.** From the 4.6 generation onward, Claude Models on Google Cloud (Anthropic managed) and Claude Models on Google Cloud (Google managed) both match the Claude API format, so `claude-sonnet-5` passes through unchanged. Restrict the branch to those models, because the Google managed offering writes earlier, dated IDs with `@` before the date.

**The fallback keeps a date that some platforms omit.** Given `claude-haiku-4-5-20251001`, the last line returns it as is. Amazon Bedrock (`bedrock-mantle`), Claude Platform on AWS and Microsoft Foundry list models from before the 4.6 generation under an ID without the date. Take those values from each platform's model table.